Breakpoint placement in Claude's prompt caching follows one rule: mark the last block that stays identical across requests. When a prompt has a static prefix followed by a varying suffix, such as a timestamp, per-request context, or the incoming message, that block is the end of the prefix. Cache writes happen only at the breakpoint, so a breakpoint on a changing block yields a prefix hash that never matches. The lookback does not rescue this case, since it finds only entries that earlier requests wrote at their own breakpoints, not stable content sitting behind the breakpoint.